A property-management inbox assistant resends every failed Claude call, including malformed ones that can never succeed. Its Python rewrite uses fast mode (`speed="fast"`) on Claude Opus 5.5 and sorts failures into three groups:

```python
def create_message_with_fast_fallback(max_retries=0, max_attempts=3, **params):
    try:
        return client.with_options(max_retries=max_retries).messages.create(**params)
    except anthropic.RateLimitError:
        if params.get("speed") == "fast":
            del params["speed"]
            return create_message_with_fast_fallback(max_retries=max_retries, **params)
        raise
    except (
        anthropic.APIStatusError,
        anthropic.APIConnectionError,
    ) as error:
        if isinstance(error, anthropic.APIStatusError) and error.status_code < 500:
            raise
        if max_attempts > 1:
            return create_message_with_fast_fallback(
                max_retries=max_retries, max_attempts=max_attempts - 1, **params
            )
        raise
```

A rate limit error on a fast request drops `speed` and retries at standard speed, which misses the prompt cache; on a request that isn't fast, it raises. Any other status below 500 raises at once. Connection errors and statuses of 500 or above resend the same request until `max_attempts`, 3 by default, is used up. That resend is needed because `max_retries=0` turns off the SDK's own retries.